# Design note: why SEP-2575 makes MCP stateless by default

**Status.** SEP-2575 ("Make MCP Stateless") is a Final Standards Track proposal for the Model Context Protocol (MCP), created 2025-06-18. It records the design as accepted. Later protocol changes appear in the current MCP specification, which is authoritative.

**Decision.** The primary design decision is to remove the mandatory initialization handshake, so that stateless interaction becomes the default. In a stateless protocol every request is self-contained and can be understood in isolation. The guiding principle is "pay as you go": simple stateless features come by default, and the overhead of state appears only where a feature requires it.

**Benefits.** The most common use cases become less complex to implement. Since any server instance can handle any request, horizontal scaling is straightforward and resilience improves.

**What replaces the handshake.** The `initialize` request and the `notifications/initialized` notification are removed. Their two jobs are split: `MCP-Protocol-Version` headers and `_meta` fields negotiate the version per request, and `server/discover` handles capability discovery.

**A related removal.** `resources/subscribe` and `resources/unsubscribe` go as well, because they obliged a server to remember each client's subscribed resources. A client now names those resources in the `notifications` param of a `subscriptions/listen` request and receives `notifications/resources/updated` on the listen stream for matching resources.

**Rejected alternative.** The authors considered keeping the stateful handshake but making it optional, letting a client either establish a persistent session or send self-contained requests. Two parallel interaction models would have required clients and servers to build, test and maintain two logic paths, with a larger surface for bugs. The option also broke the design principle of one clear, obvious way to perform a core function.